A Go developer who searches the SDK for a type named `BedrockAgentCreateParams` is looking under another language's name. In the Claude Managed Agents beta on Amazon Bedrock, the type that describes a request to create an agent varies by SDK language. C# developers use `Anthropic.Models.Beta.Bedrock.Agents.BedrockAgentCreateParams`, Java developers use `com.anthropic.models.beta.bedrock.agents.BedrockAgentCreateParams`, and the Go equivalent is `anthropic.BetaBedrockAgentNewParams`.